**Four Misconceptions About Tool Use on the Claude API**

In tool use, a developer declares tools to Claude, each with a name, a description and a JSON Schema for its inputs, and the application executes the calls that Claude makes to them. The beliefs below lead to weaker integrations.

**"The shortest name is the cleanest."** Specificity is the goal, not brevity. Between `weather` and `get_current_weather`, the second is the better choice. Names such as `search_database` and `send_email` follow the same clear, descriptive style.

**"Input checks can wait until something breaks."** Validation belongs before execution, and it belongs there always. An application with a `send_email` tool should examine the address and the message that Claude supplied first, and send only after they pass.

**"Good definitions are the whole job."** Definitions cover presentation, which has three practices: write detailed descriptions, choose specific names, and keep the number of tools limited and focused. Running a tool has two practices of its own. One is validating the inputs ahead of every execution. The other is handling errors gracefully, with messages informative enough that Claude can adapt. A carefully described `send_email` tool still needs a handler that checks its arguments and reports a failed send clearly.

**"One successful demo proves that the tools work."** A single prompt exercises a single situation. Developers should test tool interactions and confirm that Claude uses the tools correctly across various scenarios. For the email tool, these could include a complete request, a request that omits the recipient, a question that calls for no email at all, and a send that fails.